**`claude attach <name>` and `claude logs <name>`**

Claude Code 2.1.290, released October 5, 2026, added `claude attach <name>` and `claude logs <name>`. In both commands, part of a session's name works in place of the session id, so neither the id nor the complete name has to be typed. For a session named `billing-cleanup`, a fragment of that name is enough:

```bash
claude attach billing
claude logs billing
```

Running `claude --version` shows whether the installed version of Claude Code is 2.1.290 or later.